Telling a server rate limit apart from a plan usage limit became possible from the error text in Claude Code 2.1.108. In that version, 5xx/529 errors started linking to status.claude.com, and typing a slash command that does not exist began producing the nearest match as a suggestion. Finding earlier work changed too: the session list opens on the current directory, with `Ctrl+A` widening it to every project, in the `/resume` picker.